Changing a button color in an online store's theme took an agent several helper agents and far longer than it should have. The same setup did well tracing a checkout bug across many files.

Claude Opus 5 delegates to subagents, helper agents that take on part of a task, more readily than prior models. That suits independent, sizeable tracks of work, but it multiplies cost and time on small tasks. A harness that supports subagents can set deterministic caps on how many agents launch, or give explicit guidance:

```text
Delegate to a subagent only for large tasks that are genuinely independent and parallelizable, such as a wide multi-file investigation. Do not delegate work you can finish yourself in a handful of tool calls, and do not use subagents to verify or double-check your own work. If one subagent can complete the task, use one rather than several, and keep spawn counts low.
```